For an anniversary slide, an internal-tools developer at an energy company is asked for a timeline showing when each of the company's Claude organizations was created, oldest first. Nobody has kept such a record.

One request to the Compliance API's List organizations endpoint starts it. The endpoint returns every organization that the Compliance Access Key covers and requires the `read:compliance_org_data` scope.

```bash
curl --fail-with-body -sS \
  "https://api.anthropic.com/v1/compliance/organizations" \
  -H "x-api-key: $ANTHROPIC_COMPLIANCE_ACCESS_KEY" \
  -H "anthropic-version: 2026-10-21"
```

The response holds a `data` array of records with `uuid`, `name`, `created_at` and `organization_type`. Records arrive sorted by `created_at` ascending, which is already the timeline's order. Alongside `data` come `has_more` and `next_page`. When `has_more` is `true`, the developer passes the `next_page` token back unchanged as the `page` query parameter to get the remaining organizations.